Anthropic's Claude changelog entry on everyday app connectors includes a suggestion for how to use them: "Ask Claude to help plan a trip or a dinner with the apps you already use." A connector links a service to Claude, and the entry covers fifteen apps used outside work, among them Booking.com, Tripadvisor, Resy and Instacart.